A consultant wrote a script that approves staff requests for connectors at one client and now wants to sell the same automation to a startup. The startup's organization lives in Claude Console, where its developers build on Claude Platform.

The script will not carry over. It calls Approve Connector Request, `POST /v1/organizations/connector_requests/{directory_connector_id}/approve`, which enables a directory connector and approves the members waiting on it. That endpoint is part of the Connectors API, a beta that is available only to Claude Enterprise organizations. Claude Platform (Claude Console) organizations do not have it. A Claude Enterprise plan is not sufficient in every case either, because organizations with HIPAA readiness enabled are also excluded.

Before promising the work to a new client, the consultant checks two things: that the organization is a Claude Enterprise one, and that HIPAA readiness is not enabled on it.